**Why the switch won't move**

The platform lead for a tutoring app wants to stop activity recording for the team's Claude Console organization. The organization is linked to a Claude Enterprise parent and has accepted the Enterprise Frontier Safeguards (EFS) and Enterprise Data Controls terms. On the Compliance page at `platform.claude.com/data-controls/compliance`, the **Compliance API** toggle is locked on, and she suspects a browser bug.

The lock is intended. A Claude Console organization with Enterprise Frontier Safeguards can't turn off the Compliance API itself, because two features need it: Safety Cases and Access Transparency.

Switching the Compliance API off at the parent organization doesn't get around this, since it stays on for linked Claude Console organizations with Enterprise Frontier Safeguards. An organization that can't turn off the Compliance API should ask its Anthropic account team or Anthropic support at support.claude.com.